**Which Claude models have the lowest cache-read rate relative to their input price?**

Claude Fable 5.2, Claude Mythos 5.2, Claude Fable 5.1 and Claude Mythos 5.1, where a prompt caching read costs 2.5% of the base input price. The next tier is 5%, which applies to Claude Opus 5.6, Claude Opus 5.5, Claude Sonnet 5.6 and Claude Sonnet 5.5. Outside those exceptions the rate is 10%; Claude Opus 4.7 is an example, with reads at $0.50 per million tokens against a $5 input price.

No one percentage fits every model, so calculate per model. Claude Opus 5.6 at 5% of $4 and Claude Fable 5.2 at 2.5% of $8 both come to $0.20 per million tokens.